The second client of a patent-search tool has just been linked to a new Bedrock project, and the engineer assumes that the storage saved for the first client covers the whole AWS account. It doesn't.

Enterprise Frontier Safeguards (EFS) on Amazon Bedrock keeps retained prompts and responses in customer-controlled storage, and the bucket and key are saved on each end customer's project, not on the platform's account. The engineer runs this for the new project, with the key's ARN, the bucket's ARN and the ID of the account that owns the bucket:

```bash
aws bedrock put-project-data-retention-storage \
  --project-identifier "$PROJECT_ID" \
  --model-provider anthropic \
  --storage-destination customer_managed \
  --storage-configuration "kmsKeyArn=arn:aws:kms:us-east-1:111122223333:key/1234abcd-12ab-34cd-56ef-1234567890ab,s3BucketArn=arn:aws:s3:::amzn-s3-demo-bucket,s3BucketOwner=111122223333" \
  --region us-east-1
```

Should AWS answer with a `ConflictException`, Anthropic's approval hasn't reached AWS yet. The fix is to repeat the command in a few minutes.